Files and folders kept in Folder can be sold or given away, and the Folder plugin in the Claude Marketplace devotes a skill to doing so. A person would turn to it to connect Stripe, learn what can be sold, deal with prices, previews and changes, handle free downloads and emails, or see how a product did. The plugin calls this skill `folder-selling`.